**The Claude Tag Activity page**

The Activity page is found at **Organization settings > Claude Tag > Activity**. It lists every scheduled task and every one-time task across the organization, along with all network calls made using Agent Identity. Only Owners can open it. The page belongs to Claude Tag, the Slack integration in which Claude works under its own identity when tagged with @Claude. Claude Tag is in beta on Team and Enterprise plans.